An engineering manager reads that Notion lets customers run Claude as an agent inside their workspace, and he wonders what sits underneath, since his team may build something similar. Notion calls the feature External Agents, and it built the feature on Claude Managed Agents. Claude Managed Agents is Anthropic's suite of composable APIs for building and deploying agents at scale. Notion's product supplies the workspace that customers see, while the agents run through those APIs. Notion product manager Eric Liu described the integration simply: "we just pulled in the API and it worked within the product." If the manager wants the foundation that Notion used for External Agents, Claude Managed Agents is the product to evaluate.